**`agent_with_overrides` on `sessions.create`**

`agent_with_overrides` is used on `sessions.create` in Claude Managed Agents to move a single session to a different inference geography, the geography from which model requests are served. The shared agent is not edited. The target has to be an allowed geography, which means one of the accepted values, `"global"` or `"us"`, that the workspace permits in `allowed_inference_geos`.